Minutes after submitting a group of translation requests to Claude, a localization coordinator notices that he used the wrong glossary and wants to stop the work. The Claude API's beta Message Batches API allows that. His submission is a Message Batch, a group of Message creation requests, and batches may be canceled any time before processing ends:

```
POST /v1/messages/batches/{message_batch_id}/cancel
```

He puts his batch's ID in place of `{message_batch_id}`. The stop is not necessarily immediate. Once cancellation is initiated, the batch enters a `canceling` state, and during that time the system may complete any in-progress, non-interruptible requests before finalizing cancellation. Some of his translations could therefore still finish with the wrong glossary after he makes the call.